**/schedule in Claude Cowork**

Typing `/schedule` in the prompt creates a scheduled task in Claude Cowork, and opening Scheduled in the Cowork sidebar is the other way to do it. The example below checks the Hiring folder every weekday at 9am and starts the intake when a new role folder has appeared, using the `/recruiting-pipeline` skill from the Human Resources plugin.

```
/schedule Weekdays at 9am, check Hiring for any new subfolder, run /recruiting-pipeline in each one, and save the intake transcript and finished role spec there.
```